A small engineering firm hosts its Claude apps gateway on servers in its own office, away from GKE, Cloud Run and GCE, but wants inference to go to Google Cloud's Agent Platform. The sysadmin, Omar, has a service account JSON key. Knowing that `gateway.yaml` loads secrets with `${file:/path}`, he starts wrapping the key's location in that syntax.

He should leave it unwrapped. On a `vertex` upstream, the entry that routes model requests to Google Cloud's Agent Platform, `service_account_json` expects a file path and not the key's contents, so `${file:…}` expansion plays no part. Omar mounts the JSON key file as a secret and writes its path directly:

```yaml
upstreams:
  - provider: vertex
    region: us-east5
    project_id: example-prod
    auth: { service_account_json: /secrets/sa.json }
```

The service account needs `roles/aiplatform.user` on the project, or a custom role with `aiplatform.endpoints.predict`.